Claude Managed Agents (beta) is not eligible for HIPAA. The restriction covers all Managed Agents sub-features, so it includes session threads, the separate threads in which each agent of a multiagent session works. The applicable endpoints for this data handling status are `/v1/agents`, `/v1/sessions`, and `/v1/environments`.